Assign a role, Unassign a role and List members in a role are the three Zoom Roles endpoints concerned with role membership. According to the granular OAuth scopes reference in the Zoom plugin (anthropics/knowledge-work-plugins), their base scopes are as follows:

```
Assign a role            role:write:member
Unassign a role          role:delete:member
List members in a role   role:read:list_members
```

Every one of the three is also listed in an `:admin` variant and a `:master` variant, for example `role:write:member:admin`.